A security bootcamp is printing lab workbooks whose exercises all call Claude Mythos 5.2. The school is verified by Anthropic for access. The developer who maintains the labs wants to know whether the printed material can be trusted for cohorts that run through mid-2027 and into 2028.

The model's lifecycle information answers part of that. Claude Mythos 5.2 was released on November 9, 2026, and its status is "Active (verification required)". Retirement is not sooner than November 9, 2027, one year after release. Cohorts that finish before that date fall inside the commitment. The date is the earliest possible retirement and not a scheduled shutdown, so it neither promises nor rules out availability in 2028. For later cohorts, she checks the Model deprecations page, which lists lifecycle status and retirement commitments for every Claude model.